**Unedited history, different model**

Keeping a transcript untouched does not settle everything once an application routes later turns to another model. A `thinking` block's `signature` on Claude API models with preserved thinking, such as Claude Fable 5.2 and Claude Mythos 5.1, records which model produced it. Whether the current model is able to read the block is decided by a separate test, independent of the comparison of system prompt, tools and messages. That test is the model check.